**Q: Inherited a Claude API agent with poor cache hit rates. What should I grep for first?**

Look for things that change partway through a task and break the prompt cache:

- Dynamic content placed above a cache breakpoint (a `cache_control` marker).
- A structured-output format being set or changed.
- A switch of `speed`.
- A task budget changed mid-task.
- Context editing, where every pass breaks the cache, including the second and later ones.

Also check for changes to `thinking` or top-level `effort` between requests, thinking blocks dropped by the API, and model switches, since caches are per-model. Several of these live in request settings and not in the prompt text, so search the code that builds each request as well as the prompt templates.